Players in a chess-coaching app often click through to the next position before Claude's commentary on the previous one has arrived. The developer discards late answers by comparing move numbers, yet the abandoned requests stay in flight and can still be retried.

An asynchronous call in the Anthropic Java SDK, such as `client.async().messages().create(params)`, returns a `CompletableFuture<Message>`. The app should keep that future and cancel it when the player moves on. Cancellation reaches past the future itself: the SDK aborts the call's HTTP request and makes no further retry attempts.

The runtime version matters. This behavior applies on Java 9 or later. The SDK also runs on Java 8, so the developer should confirm which version the coaching server uses before counting on cancellation to end the network request.